**Saving the Data retention page with a Transcript bucket**

Saving a Claude Platform workspace's Data retention page with a bucket chosen under **Safety Case and Transcript storage** triggers a check by Anthropic. The check confirms that your customer-owned bucket is set up for Transcripts and Safety Cases. A refusal isn't limited to that one setting: the whole save stops. This behavior belongs to Enterprise Frontier Safeguards (EFS), which is in beta.